Security agents need context beyond the code, however that context reaches them. With planning cycles getting shorter, Jason Clinton of Anthropic considers it more effective to point agents at chat threads, prior reviews and the codebase, where the context already exists, than to demand detailed documents at stages that may not need them anymore. In his July 21, 2026 article, the Deputy CISO states this as the enduring principle for the Plan stage: "Connect security agents to organizational context."